Who looks at the cases that come out of a customer's Claude traffic? If the customer holds the bucket, their own team does the reviewing. The business serving that customer routes the traffic through a workspace linked to the customer alone, and it should expect reviewers to see part of its prompts and instructions in what they read. The records being reviewed are Safety Cases, part of Enterprise Frontier Safeguards (EFS).